At a language school, Claude marks short placement essays. It is meant to list the errors before it picks a level, and to finish with a class suggestion. The instructions are one dense paragraph, and on some essays the level comes first or the suggestion is missing.

Both the sequence and the completion of every item matter here. For that case, the advice for current Claude models, including Claude 4.6 and later models and Claude Haiku 4.5, is to give the instructions as sequential steps, using a numbered list or bullet points:

```text
1. List each grammar error in the essay.
2. List each vocabulary error.
3. Choose a level based on those lists.
4. Suggest one class for that level.
```

The condition is specific: lists of steps are recommended when order or completeness matters, as it does for this marking routine.